`client.organization.federation.rules.workspaces.remove(workspace_id, *, federation_rule_id)` takes a workspace off a federation rule in the Anthropic Python SDK. It sends DELETE /v1/organizations/federation_rules/{federation_rule_id}/workspaces/{workspace_id} and returns a `WorkspaceRemoveResponse`. The bare `*` in the signature makes `federation_rule_id` keyword-only, and `workspace_id` comes first. That order differs from the sibling methods `list` and `add`, whose first argument is `federation_rule_id`. In the example, `client` is the SDK client.

```python
result = client.organization.federation.rules.workspaces.remove(
    workspace_id,
    federation_rule_id=federation_rule_id,
)
```